A cloud administrator at an architecture firm likes to tear down unused resources the day a vendor relationship ends. The firm is leaving a Claude-powered specification-writing tool, and the tool's developer is drafting the farewell checklist, unsure whether to say the storage can go.

The checklist should say to leave it in place. When a platform deletes the user profile of an Enterprise Frontier Safeguards (EFS) customer on Claude Platform, the customer should keep three things: the bucket, any key, and Anthropic's access to both. Archiving the linked workspaces detaches the bucket, but the instruction to keep it still holds.

If the firm wants to remove Anthropic's access, the tool's developer talks to their Anthropic account team before that happens. The checklist can ask the administrator to notify the vendor ahead of any such change.